**`JSONRPCResultResponse` and `JSONRPCErrorResponse` after `tasks/input_response`**

`JSONRPCResultResponse` is what a server sends when it has successfully received `tasks/input_response`, the request that supplies input to a Task in Model Context Protocol proposal SEP-2322 (Multi Round-Trip Requests, created 2026-02-03). It includes the `taskId`:

```json
{
  "id": 4,
  "jsonrpc": "2.0",
  "result": {
    "_meta": {
      "io.modelcontextprotocol/related-task": {
        "taskId": "echo_dc792e24-01b5-4c0a-abcb-0559848ca3c5"
      }
    }
  }
}
```

If an error occurs, the acknowledgment is a `JSONRPCErrorResponse`. The server can then finish the task with the provided input, and the status changes to working. The SEP is a Final historical record, secondary to the current MCP specification.